Error counts on a music-playlist curation service looked alarming: every time a helper ended, the monitoring code logged a crash, yet the playlists came out fine. The lead agent there regularly consults a second model for guidance, and a cleanup job tidies away old helpers.

The signal being misread is `session.thread_status_terminated`, an event on the session stream of a Claude Managed Agents (beta) multiagent session. It carries `session_thread_id` and `agent_name` and means only that a thread, one agent's separate event stream, has terminated. The causes vary. The thread may have been archived, it may have hit an unrecoverable error, or it may have been an advisor consultation thread whose consultation ended. An advisor is a model that the primary thread consults mid-turn.

Both the cleanup job and the advisor consultations produce this event during normal operation, so the service should not count each occurrence as a failure.